An airline catering company's operations portal has a rule that any server error or rate-limit response gets resent. Its developer is extending the portal to remove finished menu-cycle projects from claude.ai, using the Compliance API's Delete project endpoint for Claude Enterprise organizations.

For projects in the new projects experience, that rule needs an earlier check. After any result other than 200, look at the `x-should-retry` header before the status code. If it says `false`, do not repeat the call, even when the status is 429 or in the 5xx range.

```python
def may_repeat(status, headers):
    if headers.get("x-should-retry") == "false":
        return False
    return status == 429 or 500 <= status <= 599
```

This Python helper tests the header first. Without that header value, a 5xx or timeout is repeated with backoff, and a 429 after at least `retry-after` seconds.